`UpdateMemoryStore` on Claude Platform on AWS is a single AWS IAM action (namespace `aws-external-anthropic`) that authorizes five routes:

```text
POST   /v1/memory_stores/{id}
POST   /v1/memory_stores/{id}/memories
POST   /v1/memory_stores/{id}/memories/{id}
DELETE /v1/memory_stores/{id}/memories/{id}
POST   /v1/memory_stores/{id}/memory_versions/{id}/redact
```

The first targets the store itself. The rest create, update and delete an individual memory and redact a memory version. Because they all map here, denying `aws-external-anthropic:Create*` still lets a principal create memories, and denying `aws-external-anthropic:Delete*` still lets it delete memories and redact versions.